# How a Claude for Manufacturing Skill Loads the Plant Profile

In Claude for Manufacturing, an unmaintained reference plugin in `anthropics/claude-plugins-official`, the `onboarding` skill records the plant profile and rates a single time. Later runs locate them without the person uploading anything or opening a project or folder. The shared rules file `shared/replies.md` prescribes these steps for any skill that reads the profile or a rate.

**1. Run `find` from the task's own folder.** The script refuses to run from inside the plugin's folder.

```
python3 -I <this skill's folder>/../../shared/scripts/plant_setup.py find
```

**2. Do the `setup_page_first` step before anything else.** This step lists the user's artifacts and brings the plant's private memory pages, such as `Plant setup: <company>` and `Plant rates: <company>`, into the task.

**3. Settle which plant is meant.** With more than one `Plant setup:` page and no company named, the skill asks which plant before it reads any page. A company's open work (its dashboard URLs, paused RFQs and supplier tracker) is on the page titled exactly `Open work: <company>`, using the same company string as the setup page. Two companies' open work is never merged.

**4. Read the files.** The profile is at `profile_path` and any rate is at `rates_path`.

**5. Fall back to an older profile only when both page and file are absent.** If there is no setup page and nothing at `profile_path`, the skill reads the `## Plant context` block from `CLAUDE.local.md` in Claude Code, or from the project's memory in Cowork.

**6. Say nothing about pages when they cannot be reached.** If the session has no artifact tools, or a call to them is refused, the skill uses the files as printed and does not mention a page.